**Should I generate a fresh UUID for `tool_use_id` when I send a tool's output back to the Claude API?**

No. That value comes from Claude's response and you copy it unchanged. When Claude requests a tool, the response includes a `tool_use` content block with three pieces of information: the tool's name, a unique `id`, and the structured `input` (the arguments). Your code runs the tool with that input and replies with a `tool_result` block whose `tool_use_id` equals the `id` of the call.

In the Python SDK, where `block` is the `tool_use` block and `run_tool` is your own dispatcher function:

```python
result = run_tool(block.name, block.input)
tool_result = {
    "type": "tool_result",
    "tool_use_id": block.id,
    "content": json.dumps(result),
}
```

The matching values tie each result to the request it answers.